**Q: Switched Claude models, and the thinking text vanished. Did I break something?**

Probably not. The `display` setting inside the Claude API's `thinking` field controls how much of the reasoning you see, and its default varies from model to model. Many models default to `"omitted"`, which gives you thinking blocks carrying a signature but no text. Set `display` to `"summarized"` to get a summary. Even then, Claude Opus 5.6 and Claude Sonnet 5.6 can return an empty block, which remains valid if it has a signature.

Requests that use thinking are also subject to limits. Adaptive thinking, where Claude decides whether to think, accepts no `budget_tokens`. The `display` value `"titles"` requires the `thinking-display-titles-2026-12-01` beta, and `"updates"` requires the `thinking-display-updates-2026-08-18` beta.